A developer building a recipe-planning assistant is filling in an internal comparison table of the services his app uses. One column asks whether the provider keeps nothing after handling a request. Since his agent's tools run on his own machines, he is about to write "yes" for Claude.

The accurate entry is narrower. The column describes zero data retention (ZDR), and Claude Managed Agents, in beta on the Claude API and Claude Platform on AWS, is not eligible for ZDR. One exception exists: self-hosted Managed Agents under Legacy ZDR. Running a self-hosted worker, the process that executes a session's tool calls on his own host, meets only the self-hosted part of that exception. Unless Legacy ZDR also applies to him, he should write "not eligible". Managed Agents sessions are stateful resources whose transcripts persist until he deletes them.